When a listing of Workspaces from the Claude API does not show the organization's default Workspace, that is the expected behavior. The beta endpoint `GET /v1/organizations/workspaces` (List Workspaces) leaves it out unless told otherwise. Getting it into the results takes one boolean query parameter with the value `true`. The name of that optional parameter is `include_default`, and an omitted value is treated as `false`.